`claude_tag_writes_not_enabled` is an error code of the beta Claude Tag API that comes with HTTP status 403. Its meaning is that changes through the Claude Tag API are not enabled for the organization. The accompanying details object is `BetaClaudeTagWritesNotEnabledErrorDetails`, and the error code is its only field.

```
BetaClaudeTagWritesNotEnabledErrorDetails
  error_code: "claude_tag_writes_not_enabled"
```